Two collaborators on a genomics paper are comparing notes. One, at a small lab, lost access to their shared research app in mid-December. The other, at a company on Claude's Enterprise plan, remembers it lasting into January. Each thinks the other has the date wrong.

Both are right. Access to the Claude Science desktop app, the standalone app that ran on a computer or a Linux server, ended on December 16, 2026. For Enterprise, it ended on January 8, 2027.

The two of them can carry on with the current Claude Science, which is part of Claude and adds scientific research tools to chats on web, desktop, and mobile. Each can go to claude.ai/move-claude-science to add a copy of their app work to Claude. For the Enterprise user, an admin may need to allow that first, as is also the case on Team plans.